# Worked Example: A Roster for a Newsletter Relaunch

Priya manages a three-person team and is working through the roster exercise in Claude Academy's course "Building Effective Human-Agent Teams." A roster records each job on the team and who does it.

**Naming the project.** The exercise starts with a project that begins soon and the people on it. Priya chooses a newsletter relaunch with herself, Tomas and Lena.

**Filling in the prompt.** The second step supplies the AI with the members, their strengths, the project and its deadline, and asks for a roster with one shared AI agent. Priya's version opens this way:

```text
Here's my team and a project we're starting: Priya (editorial planning), Tomas (writing), Lena (audience analysis); a newsletter relaunch due in six weeks. Propose a roster for a human-agent team that includes one shared AI agent like you. For each job, say who leads (a named person or the agent) and who drafts or prepares. Add how often it runs and how the work gets checked.
```

Each job needs four answers. Two rows of the roster she settles on read:

| Job | Leads | Drafts or prepares | How often | How it is checked |
|---|---|---|---|---|
| Issue outline | Tomas | Agent | Weekly | Priya reviews it |
| Reader feedback summary | Agent | Agent | Weekly | Lena compares it with the replies |

The lead column holds either a named person or the agent, and the example shows that leading and drafting can be split.

**Holding a job back.** The third step is to mark one job that she would not hand to an agent yet. Priya marks final approval of each issue.